**Application credentials, skills, and MCP servers after a switch**

Application credentials in Claude Managed Agents (beta) are whatever your application uses with the service: an API key, AWS credentials, or Google Cloud credentials. They remain usable when you switch from a cloud environment, where Anthropic runs the sandbox, to a self-hosted sandbox, where you run it. Your skills and your MCP servers carry over as well. These application credentials are different from environment variable credentials in vaults, which stop working in a self-hosted sandbox.